# Installing the Apollo Plugin: Cowork Compared With Claude Code

The Apollo plugin for prospecting, lead enrichment and outreach-sequence loading with Apollo.io works in both Cowork and Claude Code. It is an MIT-licensed plugin found under `partner-built` in the GitHub repository `anthropics/knowledge-work-plugins`. It is powered by the Apollo MCP Server, which is Apollo.io's work, while the plugin specification comes from Anthropic. The two products differ in how the plugin is installed and share the same sign-in.

| | Cowork | Claude Code |
|---|---|---|
| Method | One install link | Two slash commands |
| Marketplace | `apolloio/apollo-mcp-plugin` | `apolloio/apollo-mcp-plugin` |
| After installing | Restart Cowork | Restart Claude Code |
| Sign-in | OAuth through `/mcp` | OAuth through `/mcp` |

**Cowork.** Clicking this link installs the plugin in one step. The link names the marketplace and the plugin, `apollo`:

```
https://claude.ai/desktop/customize/plugins/new?marketplace=apolloio/apollo-mcp-plugin&plugin=apollo
```

**Claude Code.** The marketplace is added first, and the plugin is installed second:

```
/plugin marketplace add apolloio/apollo-mcp-plugin
/plugin install apollo@apollo-plugin-marketplace
```

**What is the same.** Either product should be restarted after installation, since the restart ensures that the Apollo MCP Server starts correctly. Authentication also follows one path in both. The user runs `/mcp`, picks the Apollo server, clicks Authenticate, and finishes the Apollo.io login in the browser.